**Q: Odd one. In my self-hosted Managed Agents worker (Python SDK), the `read` tool can't reach a file outside the working directory, yet the agent opened it with a shell command. Is that a bug?**

No, the path confinement was never meant to cover the shell. `AgentToolContext`, the execution context for tool calls, applies its path policy to five file tools: `read`, `write`, `edit`, `glob` and `grep`. It is a guardrail for those tools and not a sandbox.

The `bash` tool sits outside that policy. Neither `allowed_roots`, which lists extra directories that the file tools can reach, nor `read_only_roots`, which lists directories where `write` and `edit` refuse paths, limits what a shell command touches. Don't count on either option as isolation. This applies to the Claude Managed Agents beta (`managed-agents-2026-04-01`).